Several family members message one shared assistant in a household chore app. When a delayed message arrives, the app slots it into the history by timestamp, and Claude Mythos 5.1 then answers with a 400 error.

Inserting that message changed the prefix of the later thinking blocks, meaning the `system`, `tools`, and messages that came before them. The prefix check on models with preserved thinking counts very small edits. One word of a tool description is enough. Changing, inserting, moving, or deleting an earlier message counts whatever its role, so user, assistant, and system entries are all included. Altering text that precedes a thinking block inside that block's own message counts too.

Only thinking that already follows the change becomes invalid. The app should add the late message at the end of `messages`, mention its send time there, and leave it in place.